# Design note: the life of a session in the Claude Code VS Code extension

A session is a saved conversation with Claude. The VS Code extension keeps one for each conversation, which makes it possible to return to a task later or to carry several tasks side by side. Two default time limits decide where a session appears and whether it still exists.

## Listed

A session in use shows up in two lists. One opens from the **Session history** button at the top of the chat panel, where clicking a conversation resumes it. The other is the sessions list, which opens from the Claude icon in the Activity Bar and is the route to take when the button isn't visible.

## Archived

After 14 days with no activity, a session moves by default into a group named **Archived sessions**, located at the bottom of either list. To see it, turn off any filters first and then expand the group.

## Deleted

Claude Code removes sessions after 30 days by default, and that removal includes archived sessions.

## What the two limits mean together

The limits do different jobs. The 14-day one moves a session within the lists, and the 30-day one deletes it. **Archived sessions** is therefore not long-term storage under the defaults. A conversation that has sat idle for a little over two weeks is worth looking for in the archive, while an older one that appears in neither list may no longer exist.